**Finding out which tools a channel has**

Whoever sets up Claude Tag decides which tools each channel is connected to, so you may not know what Claude can use in yours. Rather than guess which tools and data sources are within reach, put the question to Claude in that channel by posting `@Claude what can you access from this channel?` and reading the list it returns.